**Claude Code's footer says `gh auth login for PR status`. On another repo it says nothing. What gives?**

Both come from a missing GitHub token, which Claude Code needs to show pull request status. For a remote on github.com, or on a GitHub Enterprise host set as `GH_HOST`, the footer gives a hint: `install gh for PR status` if the `gh` CLI isn't installed, or `gh auth login for PR status` if it is. Your first repo has `gh` installed but no token.

For any other GitHub host, Claude Code stays silent without a token, showing neither a badge nor a hint. Running `gh auth login --hostname <host>` saves the token that such a host needs.